An enterprise architect at an insurance company maintains systems that the business has relied on for years. Before he supports any AI agent project, he wants a design to work from that fits alongside that technology and can grow later.

Anthropic's financial services guide to building autonomous AI agents provides reference architectures for this purpose. The guide says that they give financial institutions blueprints for deploying Claude-powered AI agents that are secure, scalable and seamlessly integrated with their existing technology landscape. That claim applies at both ends of the range. The architect can start with a focused single-agent deployment, which handles one specific use case, or scale to a sophisticated multi-agent ecosystem, in which specialized agents collaborate on complex financial problems. The patterns are written for institutions implementing Claude in Bedrock, and the guide links to full implementation details for Claude in Bedrock.